`claude-3-haiku-20240307` is the ID of Claude Haiku 3, a model that the Claude API no longer offers. Anthropic moved it to deprecated status, meaning still functional but no longer recommended, on February 19, 2026. Retirement followed on April 20, 2026, and since then the Messages API on the Claude API returns a 404 `not_found_error` for it. Applications that depended on Claude Haiku 3 have a recommended replacement within the Haiku family: `claude-haiku-4-5-20251001`.